S&P Global's funding-digest skill, which produces a one-slide PowerPoint on recent funding rounds, prescribes a color philosophy of "Minimal, monochrome-first." The slide should feel like a high-end financial brief in which black, white and gray dominate. Color appears only in two situations: where it carries meaning, such as a red indicator for a down round or a green one for a standout metric, and where a reader would naturally expect it, as with company logos. Purely decorative color is ruled out, including background fills, accent bars and gradient effects.